**How a long-lived script uses up its output and result limits**

Everything that a script outputs from start to end counts toward its output limit, and the results of its calls are likewise totaled across its entire life. A script that stays open for a long time therefore keeps adding to the same counts. This is how async tools work in Claude Managed Agents (beta). As for the numbers themselves, async tools alter only one: the time limit of a call that turns into an MCP Task.